A project at a construction company is moving from one regional office to another, and the systems engineer handling it has to change the office label. The project carries several other labels, and he is unsure whether his change will wipe them unless he resends every one.

It will not. The Claude API's beta Update Project Tags endpoint sets or removes a project's tags by merging the changes into the tags the project already has:

```
POST /v1/organizations/apps/projects/{claude_project_id}/tags
```

Each tag pairs a tag key with a value, and values for keys the request does not name are kept. The engineer fills in `claude_project_id`, names only the office key, and the project's other tags stay as they were. Leaving a key out of the request is therefore not a way to remove its tag.